**We want a report grouped by Claude Academy course. How does the enrollments API say which course a record is for, and is the name always there?**

Two fields identify the course in a List Academy Enrollments response (`GET /v1/organizations/academy/enrollments`, a beta Claude API endpoint available only to Claude Enterprise organizations). `course_id` is the course's ID with the `acco_` prefix, and `course_title` is its current title, in English:

```json
"course_id": "acco_tk9do23ky8ac",
"course_title": "Claude Code 101"
```

The name is not always there. `course_title` is null when the course is no longer offered to the organization, whereas `course_id` is always a string. Group your report by `course_id`, and use `course_title` as the display label when it has a value.